A private equity associate has an investment committee presentation coming up and an Excel workbook for a debt-financed acquisition with most of its formula cells still empty. The lbo-model skill is written for this job. It sits under the model-builder agent plugin in Anthropic's GitHub repository anthropics/financial-services, at `plugins/agent-plugins/model-builder/skills/lbo-model/SKILL.md`. Its purpose is completing LBO (Leveraged Buyout) model templates in Excel for private equity transactions, deal materials, or investment committee presentations.

The skill covers three kinds of work: filling in formulas, validating calculations, and applying professional formatting standards that adapt to any template structure. The repository's README states that its agents draft analyst work product for review by a qualified professional and do not make investment recommendations, so the associate remains responsible for verifying the output.